A developer at an architecture firm has given Claude a tool of his own that renders a building model, and a render is slow. He wants to answer Claude's call right away, before the image exists, and hand over the finished output afterward.

Async tools on Anthropic's Messages API let him do that in two steps. When Claude calls a tool that the developer defines, his app first replies with a tool result (the `tool_result` that answers a tool call) carrying this marker:

```json
"status": "running"
```

The app then sends the final result in a later message, once the render is done. The marker tells Claude that the tool is still running, so Claude can keep working in the meantime instead of stopping. This works with Claude Opus 4.8 and newer models and isn't available in batch requests, or to some organizations and platforms.